**Too many test files in an agent's commit**

Surplus test files on an open-ended feature task can be curbed by telling Claude Fable 5.1 when tests belong in a commit. Two conditions qualify: the task requests tests, or the repository already holds tests for that type of change. Their size should match neighboring test files, at about one focused test for each stated behavior, and throwaway checks should not become permanent files. Anthropic's recommended scope prompt for Claude Fable 5.1 contains these rules and finishes by clarifying that they restrict extras only, so all requested behavior still has to be built in full.